One URL has to agree on both sides of SPIFFE federation with the Claude API. Say the trust domain's OIDC discovery endpoint is public at `https://oidc-discovery.prod.example.com` and you use `discovery` mode, in which Anthropic reads the document served there. The SPIFFE issuer must put that URL in the `iss` claim of its JWT-SVIDs (signed workload identity tokens), which in SPIRE is done with the `jwt_issuer` server setting. Anthropic's matching field, on the Workload Identity Federation issuer, is `issuer_url`.